**Worked example: sharing Claude Agent SDK sessions between two hosts through S3**

Two workers run a TypeScript Claude Agent SDK application and share no filesystem. One starts a conversation and the other must continue it. A session store solves this by mirroring transcripts to a backend that both can reach.

The developer first looks for a package to install and finds none, because the S3, Redis and Postgres reference adapters are not published as packages. The intended route is to copy the closest one, install the backend's client and adapt it. Here that means copying `examples/session-stores/s3` from the TypeScript SDK repository and installing `@aws-sdk/client-s3`.

```typescript
import { query } from "@anthropic-ai/claude-agent-sdk";
import { S3Client } from "@aws-sdk/client-s3";
import { S3SessionStore } from "./S3SessionStore";

const bucket = process.env.TRANSCRIPT_BUCKET; // a bucket your AWS account owns
if (!bucket) throw new Error("Set TRANSCRIPT_BUCKET");

const store = new S3SessionStore({
  bucket,
  prefix: "transcripts",
  client: new S3Client({ region: "us-east-1" }),
});

// First worker
for await (const message of query({
  prompt: "Hello!",
  options: { sessionStore: store },
})) {
  if (message.type === "result" && message.subtype === "success") {
    console.log(message.result);
  }
}

// Second worker, later
for await (const message of query({
  prompt: "Continue where we left off",
  options: { sessionStore: store, resume: "previous-session-id" },
})) {
  // ...
}
```

The `S3Client` is built in application code and handed to the adapter. Every reference adapter takes a pre-configured client this way, so the developer decides credentials, TLS, region and pooling.

Setting `options: { sessionStore: store }` is what attaches the store to the query; Python writes `options=ClaudeAgentOptions(session_store=store)`, and its S3 adapter is `s3_session_store.py`. While the first worker runs, each `append()` call adds one part file. When the second worker resumes, from a working directory matching the first run's, `load()` lists those parts, sorts them and concatenates them into the transcript.